**Migrating from cloud to self-hosted. Tools and skills used to be there with no effort from me. What takes over those jobs?**

Your worker takes over both. In a Claude Managed Agents `cloud` environment, built-in tools come through `agent_toolset_20260401` and skills are downloaded automatically. In a `self_hosted` environment, the worker is the process you run to claim work and execute tool calls.

For tools, the worker supplies them in one of three ways: the `EnvironmentWorker` default, `beta_agent_toolset(env)`, or the fixed set that comes with the `ant` CLI.

For skills, `EnvironmentWorker` or `AgentToolContext` fetches them into `{workdir}/skills/`. That fetch needs both `client` and `session_id`. Keep in mind that the SDK worker helpers ship only for Python, TypeScript and Go.